# Runbook: moving a Claude apps gateway upstream to Workload Identity Federation

Use this runbook when a `provider: anthropic` upstream in `gateway.yaml` authenticates with a static key or bearer and you want to stop restarting the Claude apps gateway at each rotation. Keys, tokens and key files in an upstream's `auth` block are loaded at startup, so rotating one requires a restart. A token in `identity_token_file` is the exception: replacing it takes effect while the gateway keeps running.

With Workload Identity Federation, the gateway trades your workload's OIDC JWT for a short-lived bearer and renews that bearer on its own.

1. Create a federation rule.
2. Mount the workload's OIDC JWT as a file. On Kubernetes this can be a projected service-account token, and on a CI platform it can be the platform's id-token.
3. Replace `api_key` or `oauth_token` with the federation fields:

```yaml
upstreams:
  - provider: anthropic
    auth:
      federation_rule_id: ${ANTHROPIC_FEDERATION_RULE_ID}
      organization_id: ${ANTHROPIC_ORGANIZATION_ID}
      identity_token_file: /var/run/secrets/anthropic/id-token
      # workspace_id: wrkspc_...       # required if the rule covers >1 workspace
      # service_account_id: svac_...   # optional expected-target check
```

4. Count the workspaces the rule covers. With more than one, uncomment `workspace_id` and fill it in, because it is then mandatory.
5. Decide whether to set `service_account_id`. It is never required and serves as a check on the expected target.
6. Define both environment variables, since an undefined `${VAR}` fails the boot, and restart the gateway so it reads the edited file.

Other upstreams in the list that still use a static key, token or key file continue to need a restart after each rotation.